A chain of laundromats keeps its login server at an old address that forwards visitors to a newer one, on a machine whose time runs about a minute fast. Staff never noticed. Now the company's agents need tokens from it for the machine-status tools.

Both quirks must be fixed before Keycloak is set up to accept workload authorization grants, which a self-hosted Claude Managed Agents deployment signs. The administrator needs these four things in place:

* Keycloak at an `https` URL with no redirect.
* Clocks on Keycloak and on the deployment's servers that differ by less than 30 seconds.
* The deployment's issuer URL and its key set file.
* The MCP server's exact URL and scope names.

Clock drift can show up later in testing: if a call that must work gets an `answer` of `invalid_client` or `invalid_grant`, the clocks can be the cause.